**Q: Claude Code exits on our SSH host with "A required sandbox isn't available". I don't remember requiring a sandbox. Which setting does that?**

For Claude Desktop SSH remote sessions, there are two settings to look for. One is `sshHostSandboxUnavailable` with the value `refuse` in your organization's configuration. The other is `sandbox.failIfUnavailable`, which can be set in any of four places:

* Claude Code settings on the host
* Server-managed settings
* A gateway's `code` settings
* The output of a policy helper

So if your own configuration doesn't set `refuse`, look through those four. Once you find the setting, don't follow the hint to set `sandbox.failIfUnavailable=false`, because that removes the requirement.